**Deleting a recording or changing phone settings through a Zoom integration**

Deleting one's own Zoom recording calls for a write scope, `recording:write`, whose admin counterpart is `recording:write:admin`. Listing one's own recordings needs `recording:read` (admin: `recording:read:admin`). Phone operations divide the same way: accessing one's own phone uses `phone:read` (admin: `phone:read:admin`), while managing phone settings uses `phone:write` (admin: `phone:write:admin`). The admin scopes are the Server-to-Server OAuth forms. This mapping appears in the scope table of the authorization-patterns reference that ships with the partner-built Zoom plugin for Claude.